**Older Slack channels gaining Claude Tag access from a new rule**

A Slack channel that Claude was invited to long ago can pick up a Claude Tag bundle later without anyone editing its page. This happens when its name matches a newly added pattern whose scope includes it: every connected workspace if set for all workspaces or on the **Slack** page, or only its own workspace if set on a single one. A blocked pattern overrides the match and keeps the channel off-limits, apart from some Enterprise Grid setups. The source of the new access is a channel rule.